**An extra entry in the tool call log (Claude Agent SDK)**

A developer registers a single custom tool, prints every tool call from `query`, and may find a call that they never defined. The cause is a default setting. The Agent SDK, in both Python and TypeScript, has tool search turned on, a feature that defers loading tools until Claude needs them. When Claude loads the deferred schema of the custom tool, that step can show up in the log under the name `ToolSearch`.